Rate limits on Claude Platform on AWS are managed directly by Anthropic, and AWS quota systems play no part in them. A newly created organization begins on the usage tier called Start. Ramp limits apply on this platform as well: they cap how fast an organization's token usage on a model can grow.